Claude Tag Bundles, which are named sets of access such as connectors, repositories, and credentials, don't apply to a shared Slack channel the way they apply to an unshared one. Sharing a channel with another workspace changes which Bundles apply there. A team that attaches Bundles with the Claude Tag API should plan for this before sharing a channel. The API is in beta and serves Claude Enterprise organizations only.